The maker of a static-site builder in Go gives Claude a function for writing page files, and the SDK runs it during a live reply. He wants to switch on one extra option for that function and cannot tell where it should go, since his list of functions is all he has passed so far.

The option is `EagerInputStreaming`, a field on a tool's definition. With the beta tool runner of the Anthropic Go SDK, which builds each message and runs its tool calls, it is set through the request. He still passes the tool in `tools`, the `[]anthropic.BetaTool` given to `client.Beta.Messages.NewToolRunnerStreaming`. He also puts a `BetaToolParam` in `params.Tools`, where `params` is his `BetaMessageNewParams`. That entry carries the `EagerInputStreaming` field along with the tool's `Name()`, `Description()` and `InputSchema()`.

His handler, the code that executes the tool, should check its input, because the runner doesn't validate it against the schema.